`TextBlock`, in the `\Anthropic\Messages` namespace, is the content block class whose `text` property holds the reply text of a Claude API message in the Anthropic PHP SDK. Given a `$message` from `$client->messages->create(...)`, an `instanceof` test inside `array_find` picks the block out of `$message->content`:

```php
$textBlock = array_find($message->content, static fn ($block): bool => $block instanceof \Anthropic\Messages\TextBlock);
echo $textBlock?->text;
```

The second line prints the text through PHP's nullsafe `?->` operator.